Among Claude Fable 5.2, Claude Fable 5, Claude Opus 5.6, Claude Sonnet 5.6 and Claude Haiku 5.5, only one model has adaptive thinking listed without the "always on" label, and that model is Claude Haiku 5.5. Adaptive thinking means the model decides how much to think, steered by effort, which for Claude Haiku 5.5 defaults to `medium` on the Claude API. Rates begin from $0.10 / $0.50 per million tokens (input / output). Context is 1M tokens, max output is 128K tokens, and reliable knowledge runs through June 2026.